**First call to the Compliance API Activity Feed, and how to read what comes back**

1. **Send a small request.** The endpoint is `GET /v1/compliance/activities`, and the key needs the `read:compliance_activities` scope. On Claude Models on Google Cloud (Anthropic managed) and Claude Platform on AWS, use that platform's base URL and credentials in place of a key.

```bash
curl --fail-with-body -sS \
  "https://api.anthropic.com/v1/compliance/activities?limit=1" \
  -H "x-api-key: $ANTHROPIC_COMPLIANCE_ACCESS_KEY" \
  -H "anthropic-version: 2026-10-21"
```

2. **Know what a single-organization key shows.** Sign-ins, sign-outs, and certain setting changes are written once for the parent organization, then copied to each linked organization they concern. A key restricted to one organization reads that organization's copies. Expect none for activity before December 2026, since the feed has no backfill for copies.

3. **Look for labels on uploads.** When a member uploads a file to a chat or project, the feed shows the file's MIP labels, which are Microsoft Purview sensitivity labels.

4. **Do not treat consent entries as a full history.** You receive `user_consent_recorded` and `user_consent_revoked` only for activities that have an `organization_id`. That condition applies to activities of any age.

5. **Check the key type before going to the content.** An entry points to its content through IDs such as `claude_chat_id` or `claude_file_id`. An Admin API key can call the feed, but retrieving or deleting the chat, file, or project itself requires a Compliance Access Key.